A game studio uses agents to triage player bug reports. Its engineer plans to update the agent server from a freshly provisioned admin machine and wants to avoid discovering a missing tool in the middle of the outage.

For a self-hosted Claude Managed Agents upgrade, two things belong on that machine whether the deployment uses Kubernetes or Docker Compose. The first is the new release's archive, which comes as a `.tar.gz` file. The second is `age`, an encryption tool available from https://age-encryption.org, in version 1.4.0 or later. The upgrade's backup commands use `age`, so the engineer should confirm both that it is installed and that its version is recent enough.

The backup matters when moving to 0.20.0 from an earlier release, because rolling back after the database migration might require restoring it. Kubernetes deployments need `pg_dump` on the machine as well.